**Q: Our people team lives in spreadsheets and dashboards, and I'm curious whether hooking Shapes up to Claude would save us some clicking around. What sort of questions could we actually put to it?**

The Claude Marketplace listing for the Shapes plugin names four example topics: headcount, attrition risk, "comp gaps" (compensation gaps) and time off. It adds "and more", so those four are not presented as the full range. The questions go through Shapes MCP, the connection between Claude and your live HR data. On the clicking around, the listing's claim is that you get instant answers without switching tools, meaning you ask inside Claude instead of moving to another application.